A late package, a return, an order status question, or a product refund belongs with the store, even when the Claude Duet research preview placed the order. Trouble with a charge or a wallet account goes to the wallet's provider. For Shop Pay, Shopify's wallet, that is Shop support. For Link, Stripe's digital wallet, it is Link support or the "Get help" option in the Link app. Claude support is the right contact when the product, store, or option that Claude Duet picked wasn't the one you meant.